On Monday a shift supervisor notices that the maintenance system logs a press stoppage an hour later than the production system does. He asks which department has the wrong clock.

Possibly neither does. According to `absent-is-not-zero.md`, the guidance file shared across Anthropic's Claude for Manufacturing plugin, different systems record time differently. Some store local plant time. Others store UTC (Coordinated Universal Time). A third group is naive, meaning that its timestamps carry no time zone at all. The file draws the consequence directly: "Two systems can describe the same event an hour apart and neither is wrong about its own clock." The supervisor's one-hour gap may therefore come from two recording conventions describing a single stoppage.